A platform engineer maintains a company hook that reads an environment variable to find the team's lint rules. She wants to be sure that a plugin a developer installs cannot change that value in the middle of a Claude Code session.

She should set the variable in the `env` of managed settings, the settings her organization controls. Plugins change the session's own environment with `$.env.set`. Where Claude Code's built-in sec-default mod is seated, it refuses any person's plugin, meaning one in the user tier where personally installed plugins sit, that tries to set or unset a variable managed `env` sets. The reasoning is that such a variable is the organization's to decide. Setting a variable in managed `env` is how an organization pins the variables its hooks rely on.